An application that needs Claude's output defined by a JSON schema has twenty models to choose from. The 4.x IDs are `claude-opus-4-5-20251101`, `claude-haiku-4-5-20251001`, `claude-opus-4-6`, `claude-sonnet-4-6`, `claude-opus-4-7`, and `claude-opus-4-8`. The 5.x IDs are `claude-opus-5`, `claude-opus-5-5`, `claude-opus-5-6`, `claude-sonnet-5`, `claude-sonnet-5-5`, `claude-sonnet-5-6`, `claude-haiku-5-5`, `claude-fable-5`, `claude-fable-5-1`, `claude-fable-5-2`, `claude-mythos-5`, `claude-mythos-5-1`, and `claude-mythos-5-2`. The list is completed by `claude-mythos-preview`. Every one of them supports structured outputs.